**NVDA is running, so why does Claude Code still draw boxes and spinners?**

Claude Code doesn't detect that a screen reader is active. Its screen reader mode, which swaps the visual terminal interface for plain, labeled lines of text, is opt-in, so you have to enable it yourself. Pick the scope you want:

```bash
claude --ax-screen-reader          # this session only
export CLAUDE_AX_SCREEN_READER=1   # sessions from this Bash or Zsh shell
```

To cover every session on the machine, put `"axScreenReader": true` in your user settings file. A project's `.claude/settings.json` or `.claude/settings.local.json` can't switch the mode on. Over SSH, set the variable or setting on the remote machine where Claude Code runs. The first printed line, such as `[Screen Reader Mode: on via flag]`, confirms that it worked.